A `rejected` status, read from `programs.efs.status` (`Programs.Efs.Status` in C# and Go) for an end customer marked for zero data retention (ZDR), requires the platform to:

1. Stop ZDR by moving the customer's requests for models under the platform's ZDR terms to 30-day retention.
2. Remove the customer's eligibility mark.
3. Treat them as a customer without Enterprise Frontier Safeguards (EFS), whose requests carry an unmarked user profile's ID through the workspace without EFS.